While setting up a deployment assistant, an engineer pasted a database password into the chat, and the agent saved it in its long-term notes. She corrected the note, yet the earlier snapshot in the change history still holds the password. She wants that text gone without losing the record of who edited the note.

Redaction fits this case. In Claude Managed Agents memory stores, which are in beta, each change to a memory produces an immutable memory version. Redacting a historical version scrubs its content and preserves the audit trail of who did what and when. The operation is intended for compliance workflows such as removing leaked secrets, removing PII, or fulfilling user deletion requests.

Deleting the memory would not have been enough, since versions belong to the store and remain after a memory is deleted. Her corrected note is now the head version, so the older snapshot can be redacted.